**The `--` separator in MCP Inspector stdio launches**

In an `mcp-inspector` command, `--` marks where arguments for the server begin. The MCP Inspector runs a stdio Model Context Protocol (MCP) server by spawning it as a process, and it takes everything positional as that process's command line:

```bash
mcp-inspector node build/index.js -- --verbose --config /etc/myserver.conf
```

Here `node build/index.js` starts the server, while `--verbose` and `--config /etc/myserver.conf` are handed to it. If the separator is omitted, the Inspector parses `--verbose` itself and the server never receives the flag.